A toy company's build engineer is writing the troubleshooting card for colleagues who publish plugins. Two status numbers keep appearing in support chats, and nobody is sure whether they mean "wait" or "change something".

In the Plugins API for Claude Enterprise organizations, `409` signals a conflict and has three causes:

- A name is already taken.
- A version's `content_scan` reads `processing`, meaning that its content scan has not finished. Retry once it does.
- A conflicting upload is in progress.

`413` means that the request body is over the size limit:

| Request | Limit |
| --- | --- |
| Upload | 200 MB |
| Marketplace validation | 32 MB |

The card should flag the gap between those figures, since a 60 MB archive fits the upload limit and is still too large for `validate_archive`. In that case, trim the archive or validate the repository by URL.